# Code review: a Flask receiver for Managed Agents webhooks

A developer submitted this Python handler for Claude Managed Agents webhooks, the POST requests that Anthropic sends when a session or vault resource changes state. Here `check_mac` and `handle` are the developer's own functions.

```python
@app.route("/webhook", methods=["POST"])
def webhook():
    body = json.dumps(request.get_json())
    if not check_mac(body, request.headers.get("X-Webhook-Signature")):
        return "invalid signature", 400
    handle(body)
    return "", 204
```

**The header is wrong.** Deliveries are HMAC-signed, but they carry `webhook-id`, `webhook-timestamp` and `webhook-signature`. A single `X-Webhook-Signature` header is not part of the wire format.

**The body has been altered.** Parsing with `request.get_json()` and serializing again changes the bytes, which breaks the MAC. Verification needs the raw request body.

**The verification is hand-rolled.** The Python SDK's beta method `client.beta.webhooks.unwrap()` should replace `check_mac`. It checks the signature, refuses payloads older than about 5 minutes, and returns the parsed event. Hand it the headers without modifying them.

**Retries are processed twice.** The top-level `event.id` identifies the event rather than the delivery attempt, so a retry repeats it. An ID seen before should be acknowledged and skipped.

The revised handler, where `handle` now takes the parsed event:

```python
client = anthropic.Anthropic()
seen_event_ids = set()

@app.route("/webhook", methods=["POST"])
def webhook():
    try:
        event = client.beta.webhooks.unwrap(
            request.get_data(as_text=True),
            headers=dict(request.headers),
        )
    except Exception:
        return "invalid signature", 400

    if event.id in seen_event_ids:
        return "", 204
    seen_event_ids.add(event.id)

    handle(event)
    return "", 204
```

A failed verification yields a 400, while both new and repeated events end in an empty 204.